**Writing my own retry for refusals on Claude Haiku 5.5. I heard you redeem a fallback credit so the second cache write isn't charged. Where is it on Haiku?**

There isn't one. A refusal from Claude Haiku 5.5 has no fallback credit, which is the credit that a hand-written retry otherwise redeems to avoid paying for a second cache write.

Your own retry is still a valid way to send a request that a safety classifier refused to another model. On Claude Haiku 5.5, only two approaches work: your own retry and client-side fallback, a beta SDK setting on the client where each retry is another request. Server-side fallback, the beta option in which the API retries inside one request, doesn't work for this model.